Harness design covers the code wrapped around the model call in a Claude API eval. Its main hazard is conflation, which happens whenever a non-model artifact is recorded in the same column as a genuine model result. Four examples of such artifacts are an infrastructure error, a truncated response, a broken tool and a retry delay. Once one of them is mixed in, the eval attributes to the model something that really belongs to the plumbing.